**How prompts reach the helpers in Clinical Trial Forecast**

Clinical Trial Forecast is a skill in the GitHub repository anthropics/life-sciences. It estimates the probability that a registered clinical trial meets its goal, and separate sub-agents, called helpers, carry out its steps. The prompts for those steps are kept in `prompts/` and contain placeholders, marked in the form `{{placeholder}}`, that stand for values belonging to a particular run.

No helper fills these in by hand. The script `scripts/ft_tools.py` writes the whole prompt for each step to a file, taking the value of every `{{placeholder}}` from `project.json` and from the files on disk. Each step also comes with a brief, and the brief names the file that holds the finished prompt. The helper's instruction is short: "Read the file and follow it."

A finished prompt can still describe a file layout that differs from the run's own, so the helper applies some reading rules. The first concerns paths. Paths in the prompts are relative to the project folder, and the helper learns the full path of that folder from its brief. When a prompt writes a path as `data/...`, it means the same path inside the project folder with the `data/` part removed.

A second rule concerns documents. Whatever the person supplied for the forecast sits in `sources/docs/`, and `sources/INDEX.tsv` lists it. A prompt may name some other folder of documents, but such a folder does not exist in the run.